Beta headers on the Claude API give a request access to experimental features and new model capabilities before those become part of the standard API. One example is `user-profiles-billing-2026-10-01`, the header for Linked billing, a beta feature that lets a customer's Claude organization pay for usage in your product. Requests that send `billing_policy` need that particular header.